**Code review: splitting our Claude Code managed settings by team**

The change under review moves parts of `managed-settings.json` into separate files:

```text
C:\Program Files\ClaudeCode\
  managed-settings.json
  managed-settings.d\
    10-telemetry.json
    20-security.json
    30-models.json.bak
```

**Layout.** Approved. Placing `managed-settings.d` in the same system directory as `managed-settings.json` is how Claude Code lets each team keep its own file and stop editing a shared one.

**`30-models.json.bak`.** Claude Code won't load this. It ignores names that don't end in `.json`, along with hidden files. Rename it `30-models.json` if it should apply. It will then merge last, since the base file goes first and the directory follows in alphabetical order.

**`model` set twice.** The base file contains `"model": "opus"`, and the models file sets `model` too. Single values don't combine, so after the rename the models file's value wins.

**`fallbackModel` and `modelPicker`.** The author expects the entries in the models file to be appended to those in the base file. They won't be. The later chain and the later lineup each replace the earlier one whole, so write them out in full.

**`managedMcpServers`.** Two files define a server under the same name. The later entry replaces the earlier entry completely, and `extraKnownMarketplaces` behaves the same way.

**`managedSourcesBehavior`.** The description says `"merge"` is needed for these files to combine. It isn't, because the files always merge into one source. The `"merge"` value works across sources: it applies every admin source (remote settings, MDM or OS-level policy, managed files) that delivers a policy key, leaves HKCU out, and requires Claude Code v2.1.242 or later.